Starting a brand-new Claude Code session on your own machine while holding only your phone is possible through the Claude mobile app. The command that enables it is `claude remote-control`. Two conditions apply: the CLI must be v2.1.51+, and the plan must be Pro, Max, Ultra, Team, or Enterprise. As with remote control in general, it is turned off by default, and an organization's policy can block it.